Before sprint planning, an engineering lead at a recruiting agency has to split one request into tickets: recruiters should call candidates from inside the customer relationship management (CRM) system, and each call should end up recorded against the right person.

She can take her breakdown from the "Zoom Phone Smart Embed CRM Integration" guide in the Zoom plugin, a partner-built plugin in Anthropic's knowledge-work-plugins repository. Its core architecture has five steps:

1. Authenticate users/admins with OAuth.
2. Embed Zoom Phone in the CRM side panel.
3. Capture Smart Embed events and correlate them to CRM records.
4. Fetch call history and call element details from the Phone APIs.
5. Store call outcomes, notes, and follow-up tasks.

Step 3 ties call activity to the matching candidate record, and step 5 keeps the outcome, the notes and any follow-up task from each call.